A cognitive environment, in Claude Academy's Teaching AI Fluency course, is a setting in which humans and AI work together effectively. The course names three things that successful ones include. The first is shared vocabulary. The second is established interaction patterns. The third is mechanisms for building on previous exchanges. These points appear among the key takeaways of the lesson on the Description-Discernment loop.